**`RBACGroup` object returned by Update RBAC Group**

`RBACGroup` is the object that the Claude API's Update RBAC Group endpoint returns. The endpoint changes an RBAC Group's name and is available to Claude Enterprise organizations only. An example 200 response contains seven fields: `id`, `created_at`, `name`, `role_ids`, `source_type`, `type` and `updated_at`.

```json
{
  "id": "rbac_group_012rppKaSVsmTo6NqRDXQXNF",
  "created_at": "2024-10-30T23:58:27.427722Z",
  "name": "Engineering",
  "role_ids": [
    "rbac_role_016J8xVtKpDq3Wy9ZmN2hR4s"
  ],
  "source_type": "direct",
  "type": "rbac_group",
  "updated_at": "2024-10-30T23:58:27.427722Z"
}
```